**My manager wants measured evidence before we add code-driven tool calls to our research agent on the Claude API. What has been measured?**

There are results on two agentic search benchmarks, BrowseComp and DeepSearchQA, which test multistep web research and complex information retrieval. Layering programmatic tool calling over basic search tools raised performance by an average of 11 percent, and input token use fell by 24 percent.

Programmatic tool calling means Claude writes code that invokes tools inside a code execution container and can filter the data before it reaches the context window. When you quote the figures, state the baseline: the comparison is against basic search tools without programmatic tool calling, on search-oriented benchmarks.